**What actually triggers "Browser extension is not connected" in Claude Code? I assumed it only meant the extension was missing.**

A missing extension is one of three causes. In Claude Code's Chrome integration, the message appears when the Claude in Chrome extension isn't installed and running in Chrome. It also shows up when the extension is signed in to a claude.ai account or organization that differs from the one Claude Code uses. The organization alone can be the mismatch, even on a shared account.

The third cause is on the network side: your organization's IP allowlist rejects the connection to `bridge.claudeusercontent.com`. Suspect that one if your organization uses IP allowlisting and the error survives a sign-in check, restarts and a `/chrome` reconnect.